# Code review: user profile sync for Claude Models on Google Cloud (Anthropic managed)

The pull request adds a Python job that manages Claude API user profiles on the Google Cloud platform operated by Anthropic. It creates and updates profiles, deletes stale ones, and pins the Python SDK to a release older than 2.3.0.

**Blocking: SDK version.** Python clients before 2.3.0 send user profile calls to the workspace URL, where they fail. Upgrade to the latest SDK client, or call the organization-level base URL directly.

The services planned in other languages face similar cutoffs:

| SDK | Older versions | Problem |
|---|---|---|
| TypeScript `@anthropic-ai/google-cloud-sdk` | before 1.1.1 | calls go to the workspace URL |
| Java | before 3.3.0 | calls go to the workspace URL |
| C# `Anthropic.GoogleCloud` | before 1.0.1 | calls go to the workspace URL |
| PHP | before 1.3.0 | calls go to the workspace URL |
| Go | before 2.3.0 | only `client.Beta.UserProfiles` exists |
| Ruby | before 2.3.0 | raises `NotImplementedError` |

**Blocking: the delete step.** Create, retrieve, list and update are supported here. The documentation doesn't list delete for this platform, so the job shouldn't assume that it works.

**Comment: wrong reference platform.** The description justifies its choices with Vertex AI's feature support. Vertex AI is Google's platform, documented as "Claude Models on Google Cloud (Google managed)", and its availability doesn't apply to the Anthropic-managed one. The right baseline is the first-party Claude API, and user profiles are among the listed exceptions to it.